A block that was only partly produced will be missing from a message's `content` in the Anthropic Python SDK, because it is placed in `incomplete_content` instead. This can happen in `client.beta.messages.stream()` with the `resumption-2026-10-08` beta and `resumption` enabled, where a response may stop in the middle of a block. The stream reports the cut-off block through `content_block_stop`, with an `incomplete_*` block (for example `incomplete_tool_use`) in `event.content_block` and `event.incomplete` equal to `True`.

```python
message = stream.get_final_message()
print(message.content)             # does not include the cut-off block
print(message.incomplete_content)  # holds the cut-off block
```